SEP-2640, the Skills Extension for the Model Context Protocol (MCP), was created on 2026-04-23 and has Final status. It defines how Agent Skills, directories built around a `SKILL.md` file of workflow instructions, are served as MCP resources. Its first security requirement is that host applications MUST treat MCP-served skill content as untrusted model input and apply the same prompt-injection defenses they use for any server-provided text. A live connection to a server does not make that server's skills authoritative. Hosts also MUST NOT give skill resources more authority than other context, and explicit user policy governs whether a skill is loaded at all.